**Choosing when Claude reviews pull requests across a GitHub organization**

Reviews across a GitHub organization can start when a pull request is opened, reopened, or marked ready for review; on pushes to the pull request branch; or when someone comments `@claude review`. Code Review can also be switched off for the organization. Claude Code Review labels these choices **Once after PR creation**, **After every push**, **Manual (@claude review)**, and **Off**. Automatic reviews skip drafts and pull requests from forks under any of them. All four appear in the **Review runs** menu of the organization's row, in the **Repositories** table on claude.ai's Claude Ship page.